**What goes into my Cargo dependencies for a first Claude API call? I ran `cargo new` and stopped there.**

Two crates: `anthropic`, which is the Anthropic Rust SDK, and `tokio`, the async runtime that the quickstart program runs on. Add Tokio with the `macros` and `rt-multi-thread` features turned on. The whole setup, starting from project creation, looks like this:

```bash
cargo new claude-quickstart && cd claude-quickstart
cargo add anthropic
cargo add tokio --features macros,rt-multi-thread
```

With the dependencies in place, replace the contents of `src/main.rs` with your code that calls Claude, then build and execute it:

```bash
cargo run
```

Sign in with `ant auth login` or set `ANTHROPIC_API_KEY` first, because the SDK uses those credentials automatically.